**Retrospective: the policy we built from one reference page was incomplete**

Our platform team wanted a custom IAM policy for the principal that would set up Enterprise Frontier Safeguards (EFS, in beta) on Claude Platform on AWS. We started from the "IAM actions for Claude Platform on AWS" page and copied the actions that it gives for adding cloud resources and turning on EFS: `AssumeConsole`, `CreateWorkspace`, `ListWorkspaces`, `GetWorkspace`, `UpdateWorkspace`, `RegisterKey`, `ListKeys` and `GetKey`. We assumed that anything absent from that page wasn't needed.

The assumption was wrong. EFS setup calls for ten further `aws-external-anthropic` actions, allowed on `Resource: "*"`, whether or not that page lists them. Six concern storage destinations, `RegisterAccountExternalStorage` among them. A teammate caught those six during review, but the other four were easier to overlook because their names don't mention storage:

1. `UpdateComplianceSettings` changes the Compliance API setting. This setting matters during setup: turning on EFS also turns on Access Transparency, which can't turn on while the Compliance API is off, and in that case Anthropic refuses the save.
2. `GetAccountPrograms` shows what Anthropic has approved for the organization.
3. `GetAccountWorkspacePolicy` shows the organization's policy for new workspaces.
4. `UpdateAccountWorkspacePolicy` changes that policy.

We added all ten before anyone began setup. Our policy template now keeps two lists with a comment between them: the eight actions from the reference page, and the ten EFS actions for storage, programs, workspace policy and compliance, which stay in the policy even when the page omits them.